# Specification: routing rules for a multi-platform gateway that sends compacting requests

**Purpose.** An internal gateway forwards requests that use threshold compaction (beta), the feature that summarizes older context once input reaches a token trigger. It has five destinations: the Claude API, Amazon Bedrock, Amazon Bedrock (bedrock-runtime), Claude Platform on AWS, and Claude Models on Google Cloud (Anthropic managed). Amazon Bedrock and Amazon Bedrock (bedrock-runtime) have separate model lists and count as separate destinations.

**Rule A: unrestricted models.** Messages API requests for these models may go to any of the five:

- Claude Opus 5.5, Opus 5, Opus 4.8 and Opus 4.7
- Claude Sonnet 5.5 and Sonnet 5
- Claude Haiku 5.5
- Claude Fable 5.1 and Fable 5

**Rule B: four destinations.** Claude Opus 5.6, Opus 4.6, Sonnet 5.6, Sonnet 4.6 and Fable 5.2 may go anywhere except Amazon Bedrock, which does not list them for threshold compaction. The bedrock-runtime listing does include them.

**Rule C: Claude Mythos models outside the Claude API.** Each cloud destination has its own set.

| Destination | Mythos models listed |
| --- | --- |
| Amazon Bedrock | 5.1, 5 |
| Amazon Bedrock (bedrock-runtime) | 5.2, 5.1 |
| Claude Models on Google Cloud (Anthropic managed) | 5.2, 5.1, 5 |
| Claude Platform on AWS | none |

**Rule D: product.** Both Bedrock destinations offer compaction through the Messages API only. Work that depends on compaction in Managed Agents belongs on the Claude API, Claude Platform on AWS or Claude Models on Google Cloud (Anthropic managed). Those three provide it in beta through both products, and for Managed Agents they list their Messages API models with Claude Haiku 4.5 added.